Before running a bulk edit in Jira Cloud, a site reliability engineer wants to confirm that her account may change the tickets, and she also wants to see who belongs to the on-call group.

The Jira API reference in the jira-api skill of Anthropic's claude-tag-plugins repository offers `GET /rest/api/3/mypermissions` for one's own permissions. Its comma-separated `permissions` parameter is required, and `projectKey` or `issueKey` can be added:

```
GET /rest/api/3/mypermissions?permissions=EDIT_ISSUES&projectKey=PROJ
```

For bulk checks there is `POST /rest/api/3/permissions/check`, with a body like:

```json
{"projectPermissions":[{"permissions":["EDIT_ISSUES"],"issues":[10001]}]}
```

Her second question goes to `GET /rest/api/3/group/member`, which lists the members of a group identified by `groupname` or `groupId`.